**Q: Once my claims are loaded and validated, how does the healthcare fraud-detection skill find the database?**

Through the hand-off, step 6 of the LOAD-CLAIMS.md guide in Anthropic's anthropics/healthcare repository. The guide tells Claude to print the absolute path to the claims database it has just built:

```
~/.claude/data/healthcare/fraud-detection/data-cache/corpus.duckdb
```

The main fraud-detection skill then resumes with `corpusDb=<that path>`. The `corpus.duckdb` file is the target database that the payer's converter fills with the canonical tables, and the printed path must be absolute. From there, the skill's detectors attach the file alongside the public reference tables. This hand-off is the last step of the one-time onboarding per payer.